**Briefing: the blind evaluations behind Magnific's choice of Claude**

**Question to settle.** Magnific, an AI creative platform, had to pick the model at the center of its agent. That model needed to reason and call tools reliably through a long session while respecting the brand constraints enterprise customers set for each asset.

**Method.** The company is multi-model by design, so frontier and open models were tried side by side. A fixed set of creative tasks is scored blind by human evaluators. The comparison includes Magnific's agent running on different models and other creative agents on the market.

**Scores, out of 100.**
- First round: 88.9 for the Claude-powered agent, 76.7 for other market agents, and 66.3 for Magnific's previous setup. The gain over the previous setup was 22.6 points.
- Latest round, under a stricter panel: 83.7 for the Claude-powered agent, which stayed ahead of 81.9 and 77.1.

**Decision.** In July 2026, Magnific set Claude Opus as the default for enterprise users of its main agents. Anthropic's case study gives two grounds, without naming the Opus version. Opus led on complex creative tasks, and in production its tool calls were more reliable and it stayed closer to briefs.

**Engineering view.** Francisco Castro, Magnific's VP of Engineering, sees the latest shift as one from tools to agents, which in his view calls for "a strong reasoning and tool-use model at the centre." Earlier orchestrators slipped on brand constraints. Castro said that "newer Claude models changed that with reliable tool use over long sessions and much stronger instruction following."